Instead of a haiku, the screen of a café's poetry vending machine fills with dumps of event objects. The Java code prints each piece of Claude's response exactly as it was received.

Those pieces are `RawMessageStreamEvent` objects, the chunk type of message streams in the Anthropic Java SDK. Two `flatMap` steps narrow them down to the generated text. The first keeps content block deltas, the incremental pieces of content. The second keeps the deltas that carry text.

```java
try (StreamResponse<RawMessageStreamEvent> streamResponse =
         client.messages().createStreaming(params)) {
    streamResponse.stream()
        .flatMap(event -> event.contentBlockDelta().stream())
        .flatMap(deltaEvent -> deltaEvent.delta().text().stream())
        .forEach(textDelta -> IO.print(textDelta.text()));
}
```

The last step calls `textDelta.text()` for the words and uses `IO.print`, so the fragments join up without added line breaks. `client` is a synchronous `AnthropicClient`, `params` is the `MessageCreateParams` with the poem prompt, and the `IO` output calls follow JDK 25 style.